**The `Read`, `Edit`, `Glob` tool set in the Claude Agent SDK**

`Read`, `Edit` and `Glob` make up the Claude Agent SDK tool set that lets an agent analyze and modify code. It includes `Edit`, which the read-only set of `Read`, `Glob` and `Grep` lacks, and it leaves out `Bash`, the tool for terminal commands. Pass the set as the `tools` option to limit the agent's built-in tools to it. Naming it in `allowedTools` (Python `allowed_tools`) only pre-approves the tools, leaving others callable subject to the permission mode.